**In files where you've opened Claude** is a switch under **Auto-open Claude** in the Claude for M365 settings. It matters only for a file that has no value yet for `Office.AutoShowTaskpaneWithDocument`, the setting that asks Office to open the Claude task pane with the document. When the chat first opens in such a file with the switch on, the add-in stores `true` and the per-file **In this file** switch starts on. With it off, the value stays unset and **In this file** starts off, though the random file identifier `claude.fileId` is still written. Files that already hold a value keep it.